After rolling out a monitoring agent for Claude Cowork, a security analyst named Ifeoma notices that some tasks produce no events in her console. A marketing coordinator ran a long Cowork task that morning, and nothing from it reached the vendor's dashboard. She learns that the task ran as a cloud session and asks where to install the agent for those.

She can't install it there. The endpoint detection and response (EDR) sensor integration for Claude Cowork, in beta for Team and Enterprise plans on Claude Desktop, covers only the local virtual machine (VM) on the user's computer. Some Cowork tasks run in a cloud VM that Anthropic hosts on its own servers, and an organization's EDR sensor can't be installed in that VM. Ifeoma should therefore expect sensor reports only from Cowork work that runs in the local VM.